**`client.getMediaStream()` in the Zoom Video SDK for Web**

`client.getMediaStream()` returns the stream object that an app uses for video, audio, screen share and devices in the Zoom Video SDK for Web. It works only after `await client.join(...)` has completed; a call made before joining returns undefined. The Zoom plugin's video-sdk/web skill, in Anthropic's knowledge-work-plugins repository, calls this ordering mistake the #1 issue that causes video or audio to fail.

```javascript
// WRONG
const stream = client.getMediaStream();  // undefined!
await client.join(...);

// CORRECT
await client.join(...);
const stream = client.getMediaStream();  // Works
```